**What breaks if we drop an inference geography that live sessions use?**

*We're about to tighten which inference geographies our workspace allows. Some Managed Agents sessions with async tools use one we'd remove. What symptoms should I expect?*

Expect up to three in Claude Managed Agents (beta, header `managed-agents-2026-04-01`). A `user.message` event to such a session gets a 400. An answer to a call might get the same error. The session's stream can also show `model_request_failed_error`, and its message doesn't name the geography, which makes it easy to misdiagnose.

Interrupting the agent still works while the geography is disallowed. To recover, allow the geography again in the workspace. If the stream showed `model_request_failed_error`, send a message after that.